After an hour of ideas for a charity fun run, Dev's volunteer committee has filled a shared board. One corner, about the route, is confusing, and Dev also has to hand the trustees something more orderly than scattered notes.

In Claude Whiteboards, launched in beta by Anthropic on November 10, 2026, a user can focus on any part of the board by dragging a box around it and asking Claude questions. Dev can draw a box around the route notes and ask about just that area.

Once the brainstorming is done, there are two ways forward. Claude can turn the board into a doc or deck, which gives Dev something to present. Claude can also bring the board into tools like Lucid, Miro, or Vani by Zoho, where the committee can continue working on it together.